`next_page` is a field in the response of List RBAC Group Members, a Claude API endpoint limited to Claude Enterprise organizations. Its value is a string or null. The string is a token, and supplying it as the `page` query parameter in the subsequent request retrieves the next page of data. The example response contains this one:

```json
"next_page": "eyJjdXJzb3IiOiAicmJhY19ncm91cF8wMSJ9"
```